A product manager for a language-tutoring app reads complaints that it "feels slow," although her engineers just cut the total response time. Learners in spoken practice, it turns out, mind the pause before anything appears.

For Claude API applications, the Claude Cookbook on latency optimization advises designing for perceived latency, the wait users actually feel. Some notice time to first token (TTFT), how long until any response shows; others notice time to last token (TTLT), how long the full answer takes. Speeding up one can slow the other. In the cookbook's November 2, 2026 eval, prefetching the first lookup on Opus 5.5 at low effort with fast mode cut p50 TTLT from 2.9 to 2.4 seconds but raised p90 TTFT from 0.65 to 0.92 seconds.

She should identify which wait each feature exposes and have the team optimize that measure.